You have pushed a `tunnel-gateway` image containing your forward proxy's certificate authority (CA), and a Claude Enterprise MCP tunnel on Docker Compose should now run it. The image reference is written as the repository, then `@`, then your image's digest, and it goes in `.env` as `PROXY_IMAGE`. A rebuilt `tunnel-client` image is referenced in the same form under `TUNNEL_CLIENT_IMAGE`. Sign in to your registry on each host of the install, not just on one of them.

```
PROXY_IMAGE=registry.example.corp/tunnel-gateway@<digest>
TUNNEL_CLIENT_IMAGE=registry.example.corp/tunnel-client@<digest>
```